**Is Messages API tracing limited to Anthropic's own endpoint?**

*I was under the impression that OpenTelemetry for Claude only works when you call the Claude API directly, and that cloud platforms are left out. We send Messages API traffic through several clouds, so that would hurt.*

The cloud platforms are included. OpenTelemetry tracing of the Messages API is available on all seven platforms, for all models:

- Claude API
- Claude Platform on AWS
- Claude Models on Google Cloud (Anthropic managed)
- Claude Models on Google Cloud (Google managed)
- Amazon Bedrock
- Amazon Bedrock (bedrock-runtime)
- Microsoft Foundry

Your Messages API traffic can be traced on any of these. Coverage narrows only for Managed Agents, where tracing is listed on the first three platforms above.